**Q: Which skill pattern is for encoding expert knowledge, not just calling tools?**

Domain-specific intelligence, which is Pattern 5 in Anthropic's "The Complete Guide to Building Skills for Claude." The guide says to use it when "Your skill adds specialized knowledge beyond tool access." It lists four key techniques:

- Domain expertise embedded in logic
- Compliance before action
- Comprehensive documentation
- Clear governance

The guide's illustration comes from financial compliance. In that sample payment-processing skill, the expertise appears as rules that are applied before any payment is processed, a branch on whether the compliance check passed, and an audit trail that logs the checks and records the decisions.